Comparing a baseline score with the scores of later variants only means something if the model behind the requests is the one you think it is. A substitution made silently on the server side voids all of those comparisons. For a Claude-powered app going through `/claude-api hillclimb` (iterative improvement against a fixed eval), the safeguard happens ahead of round 1: send one case through the eval and look at `model` in what comes back, ignoring what the config file says. That lone confirming run is called a smoke case.